# How to test and fix permissions for Claude's Microsoft 365 connector

On Team and Enterprise plans, Claude can check which Microsoft permissions your tenant (your organization in Microsoft Entra) has approved for the Microsoft 365 connector. Run this check once setup is finished, and run it again whenever a tool fails with a permission error.

**1. Open the connector.** Go to **Organization settings > Connectors**, open the menu in the **Microsoft 365** row, and select **See details**. If the page has tabs, open **Tools** or **Configuration**.

**2. Run the test.** Select **Test permissions**. A Microsoft sign-in window may open; if it does, sign in with your work or school account. The message **All permissions approved** means the tools listed there have what they need.

**3. Decide which tools to fix.** When tools lack permissions, **Fix tool permissions** opens. If it doesn't, select **Review errors**. Keep the tools you want and set the others to **Blocked**. Select **Continue**, or select **Done** if you blocked every one of them.

**4. Get the approval.** The button depends on your role in Microsoft:

* A Microsoft administrator selects **Continue to Microsoft Entra** and accepts the permissions there.
* Anyone else selects **Copy link** and sends the copied message to their Microsoft administrator.

Both buttons also save the limits you set on the tools in step 3.

**5. Confirm.** An approval can take a few minutes to appear in Claude. Select **Test permissions** again to see whether it has come through.